`Message`, in a streamed request made with the Claude API C# SDK, is the final result object, and the SDK builds it. It carries the content, the tool inputs, the stop reason and the usage. Developers should not assemble it by hand from delta events, the incremental updates that arrive during a stream. One way to obtain the SDK-built object is shown here.

```csharp
Message message = await client.Messages.CreateStreaming(parameters).Aggregate();
```